**Worked example: scopes for a Zoom webinar follow-up report**

A developer wants an app that summarizes a finished Zoom webinar: who registered, who attended, who missed it, what was asked, and which tracking sources the webinar had. To find the granular OAuth scopes, the permission strings that Zoom associates with individual API endpoints, the developer consults `granular-scopes.md`, a reference file in the Zoom plugin of Anthropic's knowledge-work-plugins repository.

Registration comes first. List webinar registrants uses `webinar:read:list_registrants`, and looking up one person with Get a webinar registrant uses `webinar:read:registrant`. The report only reads data, so it skips `webinar:write:registrant` for adding and `webinar:delete:registrant` for deleting registrants.

For history and no-shows, List past webinar instances uses `webinar:read:list_past_instances` and Get webinar absentees uses `webinar:read:list_absentees`. Get webinar tracking sources adds `webinar:read:list_tracking_sources`. Every scope named so far also exists with an `:admin` suffix and with a `:master` suffix.

The last two items differ. List webinar participants (`webinar:read:list_past_participants`) and List Q&As of a past webinar (`webinar:read:past_qa`) are listed with only a base and an `:admin` scope. The file shows no `:master` form for them, and the same is true of Delete a live webinar message (`webinar:delete:live_webinar_chat_message`), which this report does not call.

Written in `:admin` form, the report's scope list is:

```
webinar:read:list_registrants:admin
webinar:read:registrant:admin
webinar:read:list_past_instances:admin
webinar:read:list_absentees:admin
webinar:read:list_tracking_sources:admin
webinar:read:list_past_participants:admin
webinar:read:past_qa:admin
```

A `:master` version of the list could cover only the first five lines.